Yesterday Sofia's agent spent a long session investigating a flaky build. This morning she wants to carry on from there, and she'd also like to try a second, riskier idea as an offshoot. Her workaround has been pasting the old transcript into a fresh prompt.

The Claude Agent SDK has one option for each wish. To continue a stored session, she uses `resume`, which has the same name in TypeScript and Python. To branch a session, she uses `forkSession` in TypeScript or `fork_session` in Python. Both are fields of the options object passed when a session starts.

The working directory matters here as well. Claude Code reads it to determine which project a stored session belongs to. Sofia sets it with `cwd`, which defaults to her process's working directory.